Full support access for Claude and Claude Console accounts belongs to Pro and Max plan users, owners on Team and Enterprise plans, and Console Admins. It consists of three things: all help documentation, Fin (Anthropic's AI support bot), and further assistance from the Product Support team, which is staffed by human specialists. The Product Support team assists through the support messenger; phone and live chat support are not offered.